Forking a sample bot for her nonprofit, a volunteer coder wants to reorganize the handler that posts replies and drop some bookkeeping that looks redundant. She asks which parts are safe to move.

The Slack × Claude Managed Agents bridge in Anthropic's claude-quickstarts repository verifies `slack_route_sig`, the route signature in session metadata, and deletes it after delivering. It also remembers delivered sessions in memory and takes a per-session lock right after verifying. Both exist because the remote delete can fail and because two idle events for one session carry different event ids.

The quickstart gives forks two ordering rules. Keep the verify call between the metadata read and the first Slack call, and keep the delete of `slack_route_sig` after the delivery.